The Artifacts page, found in Claude's sidebar, is where a custom artifact is saved after Claude builds it. A custom artifact is an interactive page, like a tracker or a planner, made from scratch for a person's request. It first opens beside the conversation, and the Artifacts page lets the person open it again later on the web, the desktop app or the mobile app.